Noor manages a small events company and is sketching an agent with a developer friend, using Anthropic's Agent SDK workshop (anthropics/agent-sdk-workshop). They have a long list of jobs on a whiteboard and disagree about which ones the central agent should keep and which should be split off.

The split-off pieces would be sub-agents, specialists to which the main agent delegates. The workshop offers a rule of thumb for drawing that boundary: ask what you would hand to a specialist employee and what you would do yourself. Noor applies it to her own office. She would pass brochure translation to a translator and venue background to a researcher, so those become sub-agents. She would make the final plan herself, so that stays with the main agent.